A developer at a property management firm needs the company's server to log attendance and kick off follow-up work after each Zoom tenant meeting. Split-second speed is not a priority; a simple build is.

For this kind of job, the event-subscription guide in the partner-built Zoom plugin for Claude points to webhooks, which are server-side HTTP events that Zoom sends to an endpoint URL the developer provides. The guide rates them medium latency, account-level in scope and low in setup complexity, and names standard backend processing as their best use.

Two plugin skills are chained, `zoom-rest-api` → `webhooks`, in this order:

1. Get the meeting with `GET /meetings/{meetingId}`.
2. Filter the incoming webhook events.

The second step exists because account-level scope means events arrive for every meeting in the account, so the handler keeps only those whose meeting ID matches.